**The five WIF environment variables in a self-managed Kubernetes pod spec**

`ANTHROPIC_FEDERATION_RULE_ID`, `ANTHROPIC_ORGANIZATION_ID`, `ANTHROPIC_SERVICE_ACCOUNT_ID`, `ANTHROPIC_WORKSPACE_ID` and `ANTHROPIC_IDENTITY_TOKEN_FILE` configure Workload Identity Federation (WIF) for a pod that calls the Claude API from a self-managed Kubernetes cluster. Four of them hold IDs. The fifth holds the path of the projected service account token, the JWT that the cluster signs for the pod. The workspace ID is required when the federation rule covers multiple workspaces.

```yaml
env:
  - name: ANTHROPIC_IDENTITY_TOKEN_FILE
    value: /var/run/secrets/anthropic.com/token
  - name: ANTHROPIC_FEDERATION_RULE_ID
    value: fdrl_...
  - name: ANTHROPIC_ORGANIZATION_ID
    value: 00000000-0000-0000-0000-000000000000
  - name: ANTHROPIC_SERVICE_ACCOUNT_ID
    value: svac_...
  - name: ANTHROPIC_WORKSPACE_ID
    value: wrkspc_...
```